With thinking enabled, a plain user message that follows earlier turns does not cost the messages cache on newer Claude models, because nothing is stripped from the history. On the Claude API this holds for Claude Haiku 5.5, Sonnet from 4.6 onward, Opus from 4.5 onward including Opus 5.6, Mythos Preview, and versions 5, 5.1 and 5.2 of Claude Fable and Claude Mythos. All of these keep previous-turn thinking blocks by default.